**From a typed question to a tool-backed answer**

A user types a question into Claude for Desktop and later reads a plain-language reply built on tool output. Between those two moments, the client first forwards the question to Claude. Claude looks over the tools on offer and picks one or more. The client then runs the selected tools through a connected server and passes their results back, and Claude writes the answer that the user sees. This round trip is how tool calling works under the Model Context Protocol (MCP), where Claude for Desktop acts as the host and an MCP server supplies the tools.